**Seeing what Anthropic saw in your JWT**

You want to know which federation rule was evaluated, which claims were read from the token, and at which step validation stopped. The response to a denied Workload Identity Federation exchange on Claude Platform reveals none of that. All of it appears, along with the issuer, for recent attempts in one Claude Console view, so looking there first typically saves a round of manual claim comparisons. That view is the authentication history page.